An investigation of a flagged agent in Claude Managed Agents aims to show what happened and to stop it from happening again. After risk detection raises the flag, the administrator opens the findings, reads the finding and checks its evidence, applies the fix, and updates existing sessions. Pausing the agent before the fix is optional; a pause ends the sandboxes of all the agent's sessions, and resuming doesn't restore them.